Hosting the meeting UI in one's own website or desktop app, and generating signatures on the server side, are the two things a developer takes on when the Zoom meeting experience is embedded in an app outside the Zoom client. The `zoom-apps-sdk` skill, part of the partner-built Zoom plugin for Claude in Anthropic's knowledge-work-plugins repository, names the tool to use for this arrangement: the Zoom Meeting SDK.